**Bringing an existing workspace under Terraform**

*We created a workspace before adopting the Anthropic Terraform provider. Must I hand-write its resource block to start managing it?*

Terraform can generate the block for you. Write an `import` block naming the target address and the import ID. The resource's reference page on the Terraform Registry shows which ID to use.

```hcl
import {
  to = anthropic_workspace.research
  id = "wrkspc_01AbCdEf23GhIj"
}
```

Then generate the configuration:

```bash
terraform plan -generate-config-out=generated.tf
```

Depending on the resource, the output can be missing secrets, skill files or URLs, so fill in any such values in `generated.tf`. Run `terraform plan` to check the result, and complete the import with `terraform apply`.